Thesis students talk to a university's writing coach for weeks, and the transcripts grow huge. To cope, the developer wrote a routine that replaces the oldest twenty turns with a three-line recap before sending the conversation to the Claude API. The coach is being moved to a Claude model with preserved thinking.

That routine has to go. On models with preserved thinking, summarizing earlier turns in place invalidates every thinking block that follows the rewritten part, and the request can get a 400 error. Thinking blocks are the reasoning content that the API returns inside Claude's assistant turns.

Two alternatives are recommended over rewriting history: server-side context management and mid-conversation system messages. With those, the client code only appends, adding each assistant turn as the API returned it, thinking blocks included, and leaving earlier messages alone.